**Mistaking the expiry date for the due date**

A furniture retailer's shopping assistant had messages flagged by Anthropic. The developer fetched one, saw `content_expires_at` nearly four weeks away, and put that date on the team calendar as the day to reply.

The two dates are unrelated. `content_expires_at` says when a flagged message expires, at most 28 days after the message's own `created_at`. The reply deadline belongs to the Safety Case, Anthropic's notice listing those messages: the organization has 7 calendar days from the Safety Case's `created_at` timestamp.

Within that window, the team sends one respond request through the Safety Cases API, a beta part of the Compliance API on Claude Platform, telling Anthropic what the investigation found. Calendar the earlier date and leave time to investigate first, because that single request closes the Safety Case and the response can't be changed later.